No SDK is installed on the machine where a support engineer wants to fire one raw HTTP request at Claude. He is checking a prompt for a bike-rental kiosk's help screen, and cURL needs something to prove who he is to Google Cloud.

With Claude Models on Google Cloud (Google managed), a cURL caller can get a token from the gcloud CLI:

```bash
gcloud auth login
gcloud auth print-access-token
```

The order matters. `gcloud auth print-access-token` relies on the gcloud CLI's own login, so he runs `gcloud auth login` first, or `gcloud init` in its place. That login is a different command from `gcloud auth application-default login`, which sets up the Application Default Credentials used by the Anthropic SDK client. The identity behind the token also needs an IAM role that includes the `aiplatform.endpoints.predict` permission.